**Troubleshooting: the Ruby client class does not match the cloud offering**

Amazon Bedrock and Google Cloud each have two client classes in the Anthropic Ruby SDK, which makes them easy to mix up. Check these cases when a Claude integration targets one of those clouds.

*Case 1: the code uses `Anthropic::BedrockClient`, but the target is the `bedrock-mantle` endpoint.* That endpoint belongs to `Anthropic::BedrockMantleClient`. Switch classes and confirm that `aws-sdk-core` is in the bundle, because the Mantle client requires it.

*Case 2: the code must call the `InvokeModel` API, but it builds `Anthropic::BedrockMantleClient`.* `InvokeModel` on the `bedrock-runtime` endpoint is served by `Anthropic::BedrockClient`. Its required gem is a different one, `aws-sdk-bedrockruntime`.

*Case 3: the team uses Claude Models on Google Cloud (Google managed), and the code names `Anthropic::GoogleCloudClient`.* The Google managed offering goes through `Anthropic::VertexClient`.

*Case 4: the team uses Claude Models on Google Cloud (Anthropic managed), and the code names `Anthropic::VertexClient`.* The right class is `Anthropic::GoogleCloudClient`, which is in beta and ships in the main `anthropic` gem. Supply its workspace ID by passing `workspace_id:` to the constructor or by setting `ANTHROPIC_GOOGLE_CLOUD_WORKSPACE_ID`.

The `Gemfile` cannot separate cases 3 and 4, because both Google Cloud clients depend on the same gem, `googleauth`. Ask who manages the offering, Google or Anthropic, and pick the class from the answer. For Bedrock, the deciding question is which endpoint receives the traffic.